**I want to poll our plugin list often from a dashboard, but I'm worried about flooding the Compliance API Activity Feed with entries. Should I be?**

Polling won't add entries. Reads through the Claude Enterprise Plugins API, including listing plugins, looking one up, and reading version history, are not recorded on the Activity Feed.

Exactly one read is treated differently. Downloading the archive (a version's files) of a plugin that a member owns emits `claude_plugin_archive_accessed`. That record is not guaranteed either, so a download can happen without a matching event.

Your dashboard still has to respect the read limit of 300 requests per minute, which is counted across all of your organization's keys.